**Q: I've assembled plenty of initiation reports, and forecast assumptions often get one page of bullets. Does Anthropic's initiating-coverage skill treat them about that lightly?**

It asks for far more. Task 5 (Report Assembly) of the skill, found in the anthropics/financial-services repository, marks Projection Assumptions as critical new writing and sets a total of 2,000-3,000 words of "specific, quantified assumptions."

Claude is told to read two tabs of the Excel financial model first: the Scenarios tab, to inform the assumptions, and the Revenue Model tab, for specific product and geography projections. It then writes 8-12 points for each major product and 6-8 points for each major region. Assumptions for margins, opex (operating expenses), capex (capital expenditure) and working capital must be covered too.